Compliance API enablement in Claude Enterprise is performed by the primary owner, and it is one action whose effect covers every linked organization at once. The linked organizations are not enabled one by one. Under Centralized Management the role differs: a parent organization owner enables the Compliance API there.